An unset default for `thinking` and `effort` can be a hidden line item on a Claude API bill. If a request specifies neither parameter and the model's default runs thinking, the thinking tokens add to output-token cost. Defaults are per model and change across releases, so a cost profile looks up what the specific model does when both are omitted. Where responses carry it, the field `usage.output_tokens_details.thinking_tokens` meters thinking spend directly.